Onboarding, lead nurture, re-engagement and win-back sequences each consist of multiple emails. Claude's Marketing plugin can design such a series and draft its full copy, adding the timing, the branching logic, the exit conditions and performance benchmarks. All of this is the work of the `/email-sequence` command, one of eight skills included in the plugin.